Two services at a bike-share operator call Claude with the same external tool server: a Java rider-support backend and a Go maintenance scheduler. Claude Opus 5.6 rejects the server's name, and a search of both codebases for `mcp_servers` finds nothing to rename.

The MCP connector's fields are spelled differently in each SDK. These are the ones involved when renaming a server for Claude Opus 5.6:

| Field | Java, PHP | C# | Go |
|---|---|---|---|
| `mcp_servers` | `mcpServers` | `McpServers` | `MCPServers` |
| `tools` | `tools` | `Tools` | `Tools` |
| `server_name` | `serverName` | `ServerName` | `ServerName` |

New conversations need only the first two rows, so the Java team edits `mcpServers` and `tools` while the Go team edits `MCPServers` and `Tools`. The third row applies to running conversations, where each `mcp_tool_use` block sent back needs the new name. Because that edits earlier turns, the failing blocks might have to be dropped.